**Q: I assumed the Overstappen.nl plugin in the Claude marketplace only covers electricity and answers in plain text. Is that all it offers?**

No, its listing describes more than that. Three key features ("Belangrijkste functies") are named. The first is comparing energy rates from major Dutch suppliers, and it covers both electricity and gas ("elektriciteit & gas"). The second is receiving tailored recommendations based on your consumption or your needs. The third is viewing interactive comparison widgets directly in the chat. So by the listing's own account, gas rates are included alongside electricity, and comparisons can be viewed as interactive widgets inside the conversation.